When work items for sessions with memory stores fail on a self-hosted Claude Managed Agents worker (beta), check what the worker received. With memory support enabled, the worker won't let such a session carry on minus its stores if one particular value is missing; the work item fails instead. A custom launcher is responsible for passing that value along to the worker. It is the work item's `secret`, spelled `Secret` in the C# and Go SDKs.